Mireille builds internal tooling for a logistics team and wants to write a Claude Code add-on that stops an action partway and asks a person before it continues. She would rather read a small working example than start from nothing.

Blast Radius fits that need. It is a mod, meaning a Claude Code plugin with a hooks module that can change what Claude Code does and draw its own UI. It lives in Anthropic's `anthropics/claude-code-playground` GitHub repository, in `claude-code/mods/blast-radius`. The mod holds a risky shell command and shows what it would change before it runs. It is shared as a small, complete example of a mod that pauses a tool call and asks the user to decide.

With Claude Code 2.1.287 or later, she can try it for one session:

```bash
git clone https://github.com/anthropics/claude-code-playground.git
cd claude-code-playground/claude-code/mods
claude --plugin-dir ./blast-radius
```